**Q: Is Claude API prompt caching like a lookup table of chunks? My theory is that each paragraph gets cached separately, so swapping one out only costs me that paragraph.**

That model is wrong. Prompt caching in the Claude API is a prefix match: the cache covers the prompt from its beginning up to a `cache_control` breakpoint, which is the marker you place on a content block. A change anywhere in that prefix invalidates everything after the change.

Suppose your system prompt has five paragraphs, followed by a long conversation, and you swap paragraph two. You lose more than paragraph two. Paragraphs three through five and the whole conversation sit after the edit, so they are invalidated as well, even though their own text is identical to the previous request.